**Reviewing a pull request that saves `access_token` from every code exchange and later uses it to bill that customer. Some customers only approved `org:billing_attribution`. Safe to merge?**

Not for those customers. In Linked billing (beta, Claude Platform OAuth), the code exchange does return an `access_token` when the approval covered only the deprecated `org:billing_attribution` scope, but it isn't the customer's own access token. Don't use it as one.

Such a customer has no token of their own, so your app can bill them only as its operator service account, the identity that your back end authenticates as. If you want per-customer tokens for them, turn on `billing:attribution` and **Offline access** on the app's **Permissions** tab, make sure that the app has a default workspace, and have them approve again with `billing:attribution offline_access`.